**Q: Is the Promptfoo config in the claude-cookbooks classification folder just the notebook's model setup copied over, default settings and all?**

Not quite, because the two setups differ. The tutorial notebook, `guide.ipynb`, used Claude Haiku with default sampling settings. The Promptfoo configuration checked into the repository, `promptfooconfig.yaml`, is instead the recorded temperature sweep on `claude-haiku-4-5`, meaning a comparison across values of the `temperature` sampling setting. Keep that in mind before re-running it on another model. The evaluation's README warns that current models reject a non-default `temperature`, and for Claude Haiku 5.5 it says to drop the `temperature` lines and compare models instead.